**I sent back a Bundle's existing values unchanged and the Claude Tag API still answered `bundle_on_call`. Shouldn't a no-op succeed?**

For this Bundle, it won't. The code `bundle_on_call` means that the Bundle is part of your organization's on-call setup, and the API refuses a change request for it even when that request would alter nothing. The response has status `400` and this message:

```text
bundle_id: the on-call bundle is edited in claude.ai
```

The refusal comes from which Bundle you targeted, so resending the same values doesn't get around it. Make the change to the Bundle in claude.ai instead. This behavior belongs to the Claude Tag API beta, which only Claude Enterprise organizations can use.